The `match` argument of a domain entry update in the Claude Tag API (beta, Claude Enterprise organizations only) sets which requests the entry covers. A domain entry is a Bundle rule that allows or blocks Claude's requests to named hosts. Any list inside `match` replaces the stored one, so this Python SDK call repeats the three existing methods while adding `POST`. The hosts are left out, so they stay unchanged.

```python
client = anthropic.Anthropic()

domain = client.beta.organization.claude_tag.bundles.domains.update(
    "apr_01Tk7mWb4XcQ9dF2yLs8Vn3e",
    bundle_id="capp_011CZkZjLP1cWxj5EtMmdgbq",
    match={"methods": ["GET", "HEAD", "OPTIONS", "POST"]},
)

print(domain.match.methods)
```